A wedding singer has a recording of a ballad saved in her MegaScenes library and wants to rehearse over the backing music without the original singer's voice in the way. A friend who produces music wants something finer from the same track, with the song broken into several separate parts.

Vocal Remover, a plugin made by MegaScenes and listed in the Claude marketplace, handles both requests. It takes a song from the user's MegaScenes library and splits it in one of two ways. The first produces two files: the instrumental and the vocals. The second divides the song into six stems, which are the separate parts of a recording. The singer would use the two-file split and keep the instrumental, while her friend would choose the six stems. The plugin is added from its marketplace page with the "Add to Claude" button.